**Running a Claude Managed Agents session from the shell with the `ant` CLI**

This how-to assumes that an agent and an environment already exist in Claude Managed Agents. If `ant apply` created them from files in your repository, open `claude-lock.json` to get their IDs. Under `resources`, every entry is named after the file that defines it, for example `./agents/summarizer.md`, and carries an `id`.

**1. Create the session.** Supply both IDs and a title:

```bash
ant beta:sessions create \
  --agent agent_011CYm1BLqPXpQRk5khsSXrs \
  --environment-id env_01595EKxaaTTGwwY3kyXdtbs \
  --title "Summarization task"
```

The response reports the new session's `id`, such as `session_01JZCh78XvmxJjiXVy3oSi7K`, and a `status` such as `"running"`.

**2. Send a message.** A user turn is an event of type `user.message`. Put the session `id` from step 1 in `--session-id`:

```bash
ant beta:sessions:events send \
  --session-id session_01JZCh78XvmxJjiXVy3oSi7K \
  --event '{type: user.message, content: [{type: text, text: "Summarize the benefits of type safety in one sentence."}]}'
```

**3. Read the exchange.** After the agent has answered, list both sides of the conversation:

```bash
ant beta:sessions:events list \
  --session-id session_01JZCh78XvmxJjiXVy3oSi7K \
  --type user.message \
  --type agent.message \
  --transform 'content.0.text' \
  --raw-output \
  --format auto
```

`--type` appears twice because each occurrence names one event type to include. The transform selects the text of the first content block in every message, and `--raw-output` drops the surrounding quotes. The result is your prompt on one line, followed by the agent's reply.